# How to Handle Comments and Reviews with Windsor.ai for Social Media

Windsor.ai for Social Media, a connector in the Claude marketplace, can act on audience responses across several platforms. The available actions depend on where the response was left.

1. **Identify the platform.** Each one has its own list of supported changes.
2. **Pick a supported action.**
   - On Instagram, the connector can reply to, hide, unhide or delete comments.
   - On TikTok, it can reply to, hide or unhide comments. Deletion there covers the account's own comments and replies.
   - On YouTube, it can reply to and moderate comments.
   - On Google Business Profile, it can reply to reviews.
3. **Consider fixing the content itself.** When a comment points to a mistake, related changes are available. Published Instagram media can be deleted, and new image, Reel, carousel and story posts can be published. A YouTube video's title, description, tags and privacy can be edited, videos can be added to or removed from playlists, and new videos can be uploaded. On Google Business Profile, posts can be published, edited or deleted, photos added or removed, and the details, categories, services, service areas, attributes, address, hours and open status updated.
4. **Confirm.** The connector's listing says that Claude asks the user to confirm each change before it runs, so a reply, a hidden comment or a deletion waits for approval.

The TikTok and Instagram difference in step 2 matters most for unwanted remarks. An Instagram comment can be hidden or deleted, whereas the listed TikTok options for another person's comment are replying, hiding and unhiding.